**Worked example: scoring three emails**

`smart-urgent-detector.ts` is a TypeScript listener in the email-agent demo of anthropics/claude-agent-sdk-demos. It runs on the `email_received` event under the id `smart_urgent_detector`, and it rates each new message with `calculateUrgency(email)`. In the lowercased subject, "critical" earns 4 points, "urgent" and "asap" earn 3 each, and "important" and "deadline" earn 2 each. In the lowercased body, "immediately" and "by end of day" earn 2 each, while "urgent" and "deadline" earn 1 each. A sender containing `ceo@` adds 3, one containing `boss@` adds 2, and mail under an hour old adds 1. The helper returns `Math.min(score, 10)`.

The handler acts on two thresholds:

```typescript
if (urgencyScore < 6) return;

const isHighPriority = urgencyScore >= 8;
```

**Email A.** The subject is "Important update", the sender and body match nothing, and it was sent ten minutes ago. The sum is 2 + 1 = 3, so the handler returns with no notification.

**Email B.** A `boss@` address sent "ASAP please" two hours ago, with "by end of day" in the body. The sum is 3 + 2 + 2 = 7. That clears 6 but falls short of 8, so the user gets a `priority: "normal"` notification and the message is not starred.

**Email C.** A `ceo@` address sent "Critical deadline" thirty minutes ago, and the body says "immediately". The sum is 4 + 2 + 2 + 3 + 1 = 12, which the cap reduces to 10. The notification uses `priority: "high"`, and the handler stars the email through its `ListenerContext`, identifying it by `messageId`:

```typescript
await context.starEmail(email.messageId);
```